To have Claude Desktop go on asking before a web search in Cowork and Chat, an administrator of a third-party (3P) deployment gives `WebSearch` the value `ask` in `builtinToolPolicy`. The step became necessary on 2026-12-10, because v19.9903.0 dropped the question for web search that goes through the organization's own search provider.